Two events can make a file-based Workload Identity Federation workload resend a spent JWT to get Claude API access: an Anthropic SDK refresh that runs before the file has rotated, and a process restart that presents a previously exchanged token. Under the default single-use handling of tokens with a `jti` claim, both end in `jti_reused`. Writing a fresh JWT well before the minted Anthropic token expires keeps the file ahead of refreshes. The file in question is the one set in `ANTHROPIC_IDENTITY_TOKEN_FILE`.